**Built-in plugins in Claude Code 2.1.333**

Claude Code, Anthropic's agentic coding tool, moved several small parts of its interface into optional components in version 2.1.333. Four features became built-in plugins: the terminal progress bar, the `/radio` command, spinner tips and the busy mark in the tab title. The progress bar also changed its behavior and began to follow the tab's busy status. The spinner words and turn-end words became a built-in mod, a mod being an extension that hooks into Claude Code's events. Each of these components can be turned off in `/plugin`.

The move created a dependency. From 2.1.333, `/stickers`, `/radio`, the shipped spinner tips and words, the example prompts and the tab title's mark all need their built-in plugins to be running. Two settings are exceptions: tips from `spinnerTipsOverride` and words from `spinnerVerbs` still show without those plugins.

Because a command can now depend on a plugin that is off, the release changed the related message. When a command's built-in plugin is off or not running, the message names that plugin the same way `/plugin` lists it. Command answers changed too, and name only the plugin that wrote them.

The built-in verbs mod gained wider reach in the same version. It began to run in `-p`, the SDK, Desktop and the IDE extensions as well. Turning it off also started to apply to conversations exported from VS Code.